# One conversation, two modes: the unified Claude experience

Chat and Cowork used to be a choice that members made before starting work. The unified Claude experience merges them into one Claude experience on web, desktop, and mobile, so that choice disappears. It is generally available for Claude Enterprise organizations, and its setting is named Chat and Cowork unified.

Every conversation begins as a chat. Questions, brainstorming, and summaries of pasted text usually stay there. When a task has to do something, such as run code, create or edit files, analyze a dataset, or work across connected tools, Claude itself makes the call to upgrade the chat to a workspace. The upgrade does not open a second thread. Claude continues the same conversation in an isolated cloud sandbox and hands back the finished work for the member to review.

The sandbox is a virtual machine that Anthropic manages, and each conversation that needs one receives its own. Once the machine has been idle for a few minutes, it stops, and its disk is saved as an encrypted snapshot.

Work also moves across devices: a task begun in the desktop app can be picked up on web or mobile. Reaching a member's own machine is a separate and optional step. Through the desktop app, members can link their computers so that Claude can work with local folders, local MCP servers, and applications. The organization's device policies govern that access, and the Computer access setting governs it for web, mobile, and scheduled tasks.